**Q: What's Superhuman Mail in the Claude marketplace?**

Superhuman Mail is a plugin listed in the Claude marketplace, at claude.com/marketplace/plugins/superhuman-mail. Its listing describes it as "The best email & calendar assistant for Gmail & Outlook." That phrase is the listing's own description of the product.

The plugin brings email and calendar work into Claude. According to the listing, it supports workflows across Gmail, Outlook and Google Calendar, covering tasks such as searching inboxes and calendars, drafting replies, sending email and scheduling events. The page has an "Add to Claude" link and names 24 tools that the plugin provides.